**I was going to set up a GitHub webhook by hand so our claude.ai org plugins refresh after a merge. What URL should it point to?**

You can skip that work. For a plugin marketplace (the repository holding your organization's plugins) synced from github.com, Claude creates the webhook on the repository itself when **Sync automatically** is on. The setting appears in the **Sync from GitHub** dialog in **Organization settings**, so confirm it's on before selecting **Create**.

From then on, every push to the repository's default branch makes the marketplace sync. The default branch is also the one organization sync reads, so changes reach claude.ai once they land there.